**Subscribing to encryption key events from Python**

To be told when a customer-managed encryption key fails or recovers, register a URL with those event types in `enabled_events`. The response holds the endpoint and its `signing_secret`, so store that value securely. Subscribing to `user_profile.enforcement_action_opened` or `user_profile.enforcement_action_resolved` is accepted too, though Anthropic sends neither. For organization webhooks (beta, Claude API), Anthropic's Python SDK does the registration with `create()`:

```python
import anthropic

client = anthropic.Anthropic()

endpoint = client.beta.organization.webhooks.create(
    url="https://example.com/anthropic-webhooks",
    name="Key events",
    enabled_events=["external_key.failed", "external_key.recovered"],
)

print(endpoint.id)
```